`tres-recon-gaps` handles Step 4, Reconciliation, in the `tres-onboarding` skill, which is part of the TRES Finance blockchain accounting plugin for Claude Code. The skill fetches reconciliation gap data, displays it, and helps the user resolve discrepancies between on-chain balances and book balances. It runs after balance validation (Step 3) and before cost basis (Step 5). If no gaps exist, the step completes quickly and onboarding moves on.